# Troubleshooting one-click actions in the email-agent demo

These checks apply to an implementation of the TypeScript Actions Specification (v2) from the email-agent demo in Anthropic's `claude-agent-sdk-demos` repository. An action instance is a template with parameters pre-filled by the chat agent, shown to the user as a button.

**No button appears.** Buttons are rendered from a WebSocket message that the server sends to the client. Confirm that it arrives with this shape:

```typescript
{ type: "action_instances", actions: ActionInstance[], sessionId: string }
```

**The button is there, but clicking it does nothing.** Inspect the request travelling from client to server. It carries a type, the instance ID and the session ID:

```typescript
{ type: "execute_action", instanceId: "act_abc123", sessionId: "session_xyz" }
```

**The request arrives, but nothing comes back.** Walk through the backend component `ActionsManager` in order and find the step where progress stops:

1. It looks up the action instance.
2. It loads the template by `templateId`.
3. It creates an `ActionContext` with full capabilities.
4. It calls the template's `handler(params, context)`.
5. It logs the execution to `.logs/actions/`.
6. It returns the result to the client.
7. It injects a result message into the chat session.

Because logging follows the handler call, an entry in `.logs/actions/` shows that execution got at least as far as step 5.

**The action ran and reported failure.** The example handlers do not throw when an email operation fails. They wrap those operations in try/catch, log at the `"error"` level and return an unsuccessful result, as the newsletter-archiving handler does:

```typescript
} catch (error) {
  context.log(`Failed to archive newsletters: ${error}`, "error");
  return {
    success: false,
    message: `Failed to archive newsletters: ${error.message}`
  };
}
```

Read the returned `message` first, since it contains the underlying `error.message`.